Step 6 of the tres-rollup-rules skill, in the TRES Finance plugin for Claude Code, tells Claude to color-code the result of each rollup rule it tried to create. Green means `rollupRuleId` is present with no `validationIssues`. Yellow means `rollupRuleId` is present with only non-blocking issues, which are noted. Red means failed: an issue has `blocking: true`, there is no `rollupRuleId`, and Claude quotes the `message`. Rollup rules, which aggregate repetitive sub-transactions, start in `PENDING` status once created and activate on the next processing cycle.